While designing a desktop Model Context Protocol (MCP) client, Owen sketches two ideas: filter tools using the labels attached to them, and reveal packaged skills only when they are relevant. He already follows the MCP Progressive Disclosure Working Group, which explores organizing MCP primitives (Tools, Resources, Prompts, Tasks) beyond flat lists, and he asks who else works on nearby problems.

Two groups are related to it. The Tool Annotations IG matters for his first idea, because annotation-based filtering and selection of primitives intersects with how primitives are organized and surfaced. The Skills Over MCP WG matters for his second idea. It maintains the published Skills extension, and skill discovery and progressive disclosure overlap with grouping. Owen can therefore follow the Tool Annotations IG for filtering and the Skills Over MCP WG for skills, alongside the Progressive Disclosure group.